**New authenticated reach in an OpenShell proposal**

Should this binary be able to authenticate to this host at all? An NVIDIA OpenShell reviewer faces that question when a policy proposal would give a binary credentialed access to a (host, port) pair previously out of its reach. The policy advisor guide from OpenShell v0.1.2 describes such new authenticated reach as a change of stated intent. The gateway's prover, which examines every proposed change, labels it `credential_reach_expansion`.